To force HTTPS for one year, a Zoom App sends `Strict-Transport-Security: max-age=31536000`. MIME type sniffing is prevented with `X-Content-Type-Options: nosniff`, and referrer information is limited with `Referrer-Policy: same-origin`. Embedding by Zoom is permitted through `Content-Security-Policy: frame-ancestors 'self' zoom.us *.zoom.us`, while `X-Frame-Options: ALLOW-FROM zoom.us` handles legacy frame control. The Zoom plugin's security guide for Zoom Apps, in the anthropics/knowledge-work-plugins repository, calls these five the required OWASP headers and says that Zoom's security review wants them on every response.